**What's eating my context in Claude Code?**

*I assumed only my messages counted, but it seems to fill up fast.*

Your messages are only one part. The context window is a Claude Code session's working memory, and it holds conversation history, file contents, command outputs, CLAUDE.md, auto memory, loaded skills, and system instructions. It fills as you work until compaction, the automatic summarizing of the conversation, condenses it. To see what is taking up space, run:

```
/context
```

File contents and command outputs occupy the window just as your own prompts do.